**Will code that calls Claude through the OpenAI SDK keep working?**

Staying fully functional, with no breaking changes, is the intent for the layer that lets an OpenAI SDK reach Claude. That intent comes with a qualification: Anthropic ranks the reliability and effectiveness of a different interface higher than this OpenAI SDK compatibility layer. A project that wants citations, prompt caching, thinking or PDF processing as part of the full feature set should build on that interface, which is the native Claude API.